A journalism student wants to turn a recorded press briefing into questions for a follow-up interview. She has an Anthropic key ready and the recording on her laptop, and she wonders what else she needs before class.

For the Claude Cookbook's Deepgram prerecorded-audio notebook (Python, published April 10, 2024), she needs two more things. The first is an account with Deepgram, the service that does the transcription, along with a personal Deepgram API key. The second is a URL to an audio file hosted on a server, so her recording has to be reachable by link. Both values go into variables in the transcription cell:

```python
DG_KEY = "🔑🔑🔑 Your API Key here! 🔑🔑🔑"
AUDIO_FILE_URL = "https://static.deepgram.com/examples/nasa-spacewalk-interview.wav"
```

She replaces the `DG_KEY` placeholder with her Deepgram key and the sample address in `AUDIO_FILE_URL` with her own link. New users can sign up at https://dpgr.am/prerecorded-notebook-signup.